An indie developer presses the button to enter a video room in his Unity board-game app, and the attempt fails at once, before any audio or video appears. He wants to know where to look first.

The fast decision tree in the Video SDK Unity runbook, part of the partner-built Zoom plugin in Anthropic's knowledge-work-plugins repository, maps symptoms to likely causes. For this symptom it reads: "Join fails immediately -> invalid/expired token or session field mismatch."

That leaves two things to inspect in his Zoom Video SDK integration. One is the session JWT (JSON Web Token) that the backend generates, which may be invalid or expired. The other is the set of session fields, `sessionName`, `userName` and role type, which the runbook says are resolved before joining and which may be mismatched.